A team behind a bike-rental booking site wants a code reviewer that can act on GitHub. The developer is unsure where the connection is configured, and whether a secret belongs in the reviewer's definition.

In Claude Managed Agents (beta), the agent declares the GitHub MCP (Model Context Protocol) server in `mcp_servers` and adds a matching `mcp_toolset` to `tools`. The definition holds the server URL but no authentication token. With the Python SDK:

```python
agent = client.beta.agents.create(
    name="Code Reviewer",
    model="claude-opus-5-6",
    system="You are a code review assistant with access to GitHub.",
    mcp_servers=[
        {
            "type": "url",
            "name": "github",
            "url": "https://api.githubcopilot.com/mcp/",
        },
    ],
    tools=[
        {
            "type": "agent_toolset_20260401",
            "configs": [
                {"name": "web_search", "enabled": False},
                {"name": "web_fetch", "enabled": False},
            ],
        },
        {"type": "mcp_toolset", "mcp_server_name": "github"},
    ],
)
```

The `mcp_server_name` value, `"github"`, refers to the server's `name`. This example also includes `agent_toolset_20260401` with `web_search` and `web_fetch` switched off.